**Getting finished code instead of stubs from a coding agent**

Stubs and placeholders are unfinished pieces of code that someone must still fill in. A developer who wants an agent to deliver the whole implementation can use Claude Opus 5, which completes the task instead of leaving such gaps. The prompting pattern that gets its best performance is to state the entire specification at the start and then let the model run with it.